A script that starts life on a laptop and later moves into a CI pipeline changes how it authenticates to the Claude API. While it runs on the developer's own computer, the developer signs in with one CLI command:

```bash
ant auth login
```

If the script makes direct HTTP requests, it needs an access token, and it can get one before and after the move. Once the code runs in CI, or on a server that has an identity provider, the method to use is Workload Identity Federation.